**Q: Our security template says to vault every OAuth identifier. Does that apply to the client ID for signing in with Claude? Also, where does branding go?**

The client ID is public, so it isn't a secret to protect. After you create the OAuth app for signing in with Claude (a beta feature) in the Claude Console, copy the ID from the new app's page. The value that does need protecting is a client secret, if your confidential client uses one.

Branding lives on the app's **Appearance** tab, in this order:

1. Add your app's homepage.
2. Click **Save changes**.
3. Upload the app's logo.